**Resume and fork on models with preserved thinking**

Resuming a saved Claude API conversation needs no special request type. On a model with preserved thinking, such as Claude Sonnet 5.6, it is simply the next request, and `system`, `tools`, and the earlier `messages` must carry the values they had before. That requires storing exactly what was sent and what came back. Forking starts a branch from the same history. The branch's instruction goes in its first new user message, or in a `role: "system"` message placed after that user message on a model that accepts system messages.